A grant-writing service charges customers a flat fee per proposal, so no single proposal may run up an open-ended Claude bill. The developer's hand-written loop continues the response every time it pauses and currently has no stopping rule except completion.

This loop uses Resumable Messages, the Claude API beta feature (header `resumption-2026-10-08`) that resumes a turn with further requests, each of them billed when served. When code resumes every pause, the way to control spend is to total `usage` and stop at the application's own limit for the turn:

1. Choose a limit per proposal.
2. After each request, add its `usage` to a running total for the turn.
3. When the total reaches the limit, send no more resuming requests.

Setting `max_tokens` or `server_timeout_minutes` cannot replace this running total, because each one limits only a single request.